**Q: What goes into the requirement citation on a claude-for-manufacturing NCR, and can I skip it?**

The field is `requirement_cited`. The plugin's contract for the nonconformance report (NCR) calls it the field that gates the chain and marks it "Required to proceed". It is an object with five keys: `source`, `document`, `locator`, `characteristic` and `stated_value`. The contract's example is:

```yaml
requirement_cited:
  source: "customer drawing"
  document: "4471-B-drawing.pdf"
  locator: "p2, datum B, 4x mounting holes"
  characteristic: "true position"
  stated_value: "0.002 in max"
```

It may be null in one case only, when the required boolean `requirement_not_locatable` is true because the requirement could not be found. The consuming skill, `root-cause-capa`, blocks when the cited requirement is missing.